**`is_error` on `agent.mcp_tool_result` with a `wag` credential**

The `is_error` field on an `agent.mcp_tool_result` event is how a Claude Managed Agents session reports a token failure that occurs during a tool call. With a `wag` credential (workload authorization grant, beta), the field is set when Anthropic can't get a valid access token or when the MCP server rejects the token. The Java and PHP SDKs name the field `isError`, and the C# and Go SDKs name it `IsError`.